**Welcome memo for a new Claude Enterprise admin: handling requests for more usage**

Starting this week you share the job of answering spend limit increase requests, which are members' asks for a higher cap on their Claude spend. We read and resolve them through the Spend Limits API with an Enterprise Admin API key.

Every request begins in claude.ai, when a member clicks **Request more usage**. The API has no way to file one, so you cannot open a request for somebody else through it. A new request waits in `pending` until an admin acts, then finishes as `approved` or `denied`. Both of those statuses are terminal.

Expect repeat requests. Each member may hold a single `pending` request, and an open request is the only thing that stops them from filing another. Someone you decline in the morning can ask again straight away. Declining also leaves you free to change your mind: you can raise that member's spend limit directly at any time afterward.

When you look through history, be careful about who did what. A `denied` request always means an admin declined it. An `approved` request has three possible explanations:

- An admin approved it explicitly.
- Some other admin action raised the member's spend limit.
- Anthropic support raised a spend limit on the organization's behalf.

Finally, know that members hear about your decision. Anthropic sends the member an email on approval or denial by default. If one of our own tools already delivers the news, include `suppress_notification: true` in the approve or deny call, and that email is not sent.